**Glossary: the vocabulary of refusals on Claude Platform**

**Refusal.** A request that a Claude model declines. Anthropic's "Refusal responses" reference lists the fields that a refusal carries and says when one arrives, so it is the place to start when writing code that has to recognize one.

**Refusal category.** A value that classifies a refusal. For every value, the "Refusal categories" reference gives three pieces of information: the ground that the value covers, the models that return it, and the way to handle it. Because the handling advice is attached to individual values, reading the category of a particular refusal tells a developer which advice to follow.

**Fallback model.** A model that takes over a request after another model refused it. Two questions about these models are settled in the "Fallback models" reference. One is which models are able to take over. The other is what has to change in the request when one of them does.

**Ways of falling back.** Claude Platform has three: server-side fallback, client-side fallback through SDK middleware (`BetaRefusalFallbackMiddleware` in the Anthropic Python SDK), and a retry that the developer writes.

**Where refusals show.** Batches, threads, compaction and Managed Agents can each surface a refusal. Anthropic describes the form that a refusal takes in all four, within "Refusal responses". An application that uses any of these features should check the description for that feature before relying on its detection code.